Step 4 of the `tres-request-skill-update` skill, part of the TRES Finance plugin for Claude Code, tells Claude to show the user a preview of the feedback in this layout:

```
Headline: {concise summary — max 80 chars}

Category: {Bug report | Feature request | Improvement | New skill idea | MCP issue | Positive feedback | General}
Area: {skill name, "MCP", or "General"}
Org: {orgName}
```

Below these fields come a structured description (context, substance, supporting details and impact) and `Tags: {comma-separated list}`. Claude revises the preview if the user wants edits and submits only after explicit confirmation.